**Update Federation Issuer: when a Console session may be needed**

Update Federation Issuer, the Claude API endpoint at `POST /v1/organizations/federation_issuers/{federation_issuer_id}`, changes a registered external OIDC identity provider and is called with an `org:admin` OAuth access token. An extra constraint depends on the federation rules that the issuer backs. If the issuer backs a rule whose scope is something other than `workspace:developer` or `workspace:inference`, the update may require a Console session.